A legal operations manager has been asked to write a short inventory of what a Claude add-on for deal and board work contains, so that his colleagues know which part to reach for.

The plugin is Corporate Legal, and its Claude marketplace listing shows seven included components. Two concern setup: cold-start-interview runs the initial interview, and customize changes one thing in the practice profile without repeating it. Four concern transactions. The ai-tool-handoff component passes high-volume clause extraction to a bulk-review tool such as Luminance or Kira, closing-checklist tracks what is blocking close, deal-team-summary turns diligence findings into a briefing, and dataroom-watcher monitors the virtual data room for new uploads. The remaining component, board-minutes, drafts board or committee meeting minutes in the user's house format. His inventory can list those seven names exactly as written.